**We're on Slack Enterprise Grid. If I loop over workspaces and list their channels in the Claude Tag API, have I covered them all?**

Not yet. The loop is the right start: call List Slack Workspaces, then List Slack Channels for each workspace, set `include_inherited` to `true` on both, and read every page of each list. An organization that connected an Enterprise Grid has one more call to make, listing the channels stored under the Grid's ID. Even then, the lists hold only channels that are set up, and Grid workspaces that aren't set up must be checked in claude.ai. The Claude Tag API is in beta for Claude Enterprise organizations only.